**`!configure` in a Claude Tag channel**

`!configure` is the Claude Tag command that returns a link to a channel's Configure page on claude.ai. Run it in the channel, with no extra words:

```text
@Claude !configure
```

Claude replies in the thread with the link. On the Configure page you tailor how Claude works in that channel, for example by editing its channel instructions. The **Configure** link in the footer of any Claude reply opens the same page. The command doesn't work in Slack Connect channels, which are shared with another company.